Tomás runs legal operations and wants to know which files a timeline tool reads before it starts, and where the finished timeline ends up.

For the `/chronology` skill in the litigation-legal plugin (Anthropic's anthropics/claude-for-legal repository), there are two inputs to load first. The skill tells Claude to read the matter's `matter.md` for the theory, pivot fact and key facts, and the plugin's `CLAUDE.md` for the document storage sources and the default matter folder pattern. The result goes to `chronology.md` in the same matter folder, or to a format variant when a flag asks for one.

```
~/.claude/plugins/config/claude-for-legal/litigation-legal/matters/[slug]/matter.md
~/.claude/plugins/config/claude-for-legal/litigation-legal/CLAUDE.md
~/.claude/plugins/config/claude-for-legal/litigation-legal/matters/[slug]/chronology.md
```

Here `[slug]` is the matter's identifier. The theory matters because the skill tags each event's significance against it.